**Faster iteration when you trust Claude Code's file changes**

Once you are comfortable with the edits Claude makes in the Code tab of Claude Desktop, you can stop approving them one by one. One permission mode lets edits and everyday filesystem commands like `mv`, `mkdir`, and `touch` go through automatically, while other terminal commands that aren't read-only still prompt you when the session isn't a cloud session. Expect fewer prompts in most cloud sessions, where most shell commands and most edits proceed unasked. That mode is **Accept edits** (`acceptEdits`).